**How the writing-speed note is counted**

The writing-speed note, which the API inserts into the system prompt to give Claude Sonnet 5.6 its approximate writing speed, is treated differently by billing and by limits. Billing leaves it out, so its text costs nothing. Limits include it: the note occupies part of the context window, and it also counts against a task budget whenever one is in use.